Claude Code channels, the MCP servers that push outside events into a session, come in one-way and two-way forms. A one-way channel forwards alerts, webhooks or monitoring events for Claude to act on. A two-way channel, such as a chat bridge, also exposes a reply tool, which Claude uses to send messages back. Channels are in research preview, and Team and Enterprise organizations must explicitly enable them.